A product operations lead juggles a launch across many separate Claude conversations and copies notes between them by hand. He has heard of a newer way of working in which Claude keeps the strands together, and he asks IT to let his team try it before the rest of the company.

On a Claude Enterprise plan, the Projects (beta) capability in custom roles controls this. It is the ability to use the new version of projects, where Claude coordinates work across threads. An administrator who manages roles can grant it in a custom role under Organization settings > Roles and assign that role to the team's group. The members' role must be "Custom," and the feature has to be enabled at the organization level. He should plan around one limit: the new version of projects is in beta and can't be shared.